A nurse manager at a rheumatology practice fields the same kinds of questions every week. Will Medicare pay for this injection given in the office? For this blood test? For a piece of equipment the patient takes home? She has been answering from memory and a binder.

These questions fall under Medicare Part B policies, which the CMS Coverage connector lets Claude users search, retrieve and monitor. The policies determine whether Medicare pays, and under what circumstances, for medical services, procedures, durable medical equipment (DME), laboratory tests and injectable drugs administered in medical settings across the United States. With the connector enabled, she asks Claude about the injection, the test or the equipment in plain words. Questions about Part D prescription drug formularies or Part A inpatient hospital coverage are outside what the connector includes.